# Code Review: Keeping a Git Agent on Its MCP Tools

A developer using the Claude Agent SDK for Python wants an agent that explores repository history using only the tools of the Git MCP (Model Context Protocol) server. Here `git_mcp` is a dictionary that registers that server under the name `git`. The submitted options are:

```python
options = ClaudeAgentOptions(
    model="claude-opus-5-5",
    mcp_servers=git_mcp,
    allowed_tools=["mcp__git"],
    disallowed_tools=["Task"],
    permission_mode="acceptEdits",
)
```

**Approved: `allowed_tools`.** The SDK names MCP tools `mcp__<server>__<tool>`, so this server's tools appear as `mcp__git__git_log`, `mcp__git__git_status`, `mcp__git__git_branch` and so on. Listing `"mcp__git"` matches how the Claude Cookbook example allows them.

**Change requested: the subagent tool's name.** "Task" is the name this tool had before claude-agent-sdk 0.2. From that version on it is called "Agent", so the entry should be updated.

**Change requested: the rest of `disallowed_tools`.** The goal is MCP tools only, yet Bash is not blocked, which leaves git commands in a shell as an alternative route. The Cookbook example closes this off by disallowing `Bash`, `Agent`, `WebSearch` and `WebFetch`.

**Change requested: settings.** Add `setting_sources=[]`. With an empty list the agent loads no user or project settings, and the only MCP servers in play are those configured in this code.

The revised version:

```python
options = ClaudeAgentOptions(
    model="claude-opus-5-5",
    mcp_servers=git_mcp,
    allowed_tools=["mcp__git"],
    disallowed_tools=["Bash", "Agent", "WebSearch", "WebFetch"],
    permission_mode="acceptEdits",
    setting_sources=[],
)
```